Sofia built a plugin for her architecture firm that checks each prompt, and it fires on her own laptop, where she has loaded it many times. Before announcing the rollout, she wants evidence that a colleague starting fresh gets the check too.

The check is a hook, which runs at a set point in a session, and her Claude Code managed settings install the plugin for Claude Desktop on 3P. To confirm it, Sofia signs in to a device as a user who has never loaded the plugin. She sends a first message in a new task, sends another first message in a new Code session, and checks that the hook ran each time.

The conversation itself won't reveal a failure. If Claude Code can't clone the plugin's marketplace, the session continues without the plugin and its hooks, and nothing on the conversation says so.